**Saw a deprecation notice on the tunnels Admin API. Has it stopped working?**

*Inherited scripts that send `mcp-tunnels-2026-05-19`. How much do I need to change?*

The previous Admin API surface for MCP tunnels is deprecated but keeps working during a migration window. Moving to the Tunnels REST API on Claude Platform takes three updates:

| | Previous | Current |
| --- | --- | --- |
| Path | `/v1/organizations/tunnels` | `/v1/tunnels` |
| Beta header | `mcp-tunnels-2026-05-19` | `mcp-tunnels-2026-06-22` |
| Token scope | `org:manage_tunnels` | `workspace:manage_tunnels` |

The scope is the one on your Workload Identity Federation (WIF) token, so changing the URL and header alone doesn't finish the job. The old endpoints stay documented in the Admin API reference with the notice you saw. MCP tunnels are in research preview.